**At what point does a bucket get bound to our organization?**

*We run two organizations on Claude Platform, and I want to be careful about which one gets which bucket for Enterprise Frontier Safeguards.*

The tie forms once a workspace uses the bucket. From then on, that customer-owned bucket is tied to the organization the workspace belongs to, and you should treat the tie as permanent. Settle your bucket-to-organization mapping before you select storage for an Enterprise Frontier Safeguards (beta) workspace and save.

If the bucket is on Google Cloud Storage, also read "Use your Cloud Storage bucket in a workspace" before saving.